# Plan Review: A Draft for Scaling Claude Cowork

A reviewer comments on an administrator's draft for expanding Claude Cowork, the Claude product for delegating multi-step work, beyond its enterprise pilot.

> **Draft:** Add teams in order of headcount.

Size is the wrong sort key. Start with teams whose regular output is deliverables such as decks, analyses, reports, and formatted documents, and whose current tools have connectors available in claude.ai.

> **Draft:** Give every new team the same general onboarding and all connectors on one date.

Repeat the pilot pattern team by team. Each one needs 2–3 high-value delegation workflows, a local champion (an enthusiastic adopter who supports peers), and onboarding tailored through department-level sessions. Add role-based access control (RBAC) groups progressively, and enable further connectors according to what each team needs.

> **Draft:** Report usage counts to leadership when asked.

Counts show whether people use Cowork. At this stage, shift the emphasis from whether and how deeply they use it to whether it is paying off. Put short case studies from team leads beside the quantitative data, and commit to a regular cadence, for example quarterly business reviews.

> **Draft:** Send all questions to the general claude.ai support queue.

Integrate with the IT helpdesk so that Cowork issues reach the right team, kept apart from general claude.ai support if possible. Publish clear escalation paths for things that break and for requests for access or more usage. Then add the missing channels: a dedicated communications channel where champions are active every day of the first month, weekly office hours where users bring real tasks, and monthly user groups in which teams present the skills or plugins they have built.